Attaching a file to a message inside a project in claude.ai's new projects experience gives the project a copy of its own, distinct from what the user uploaded. That separation matters at deletion time, since the upload can survive when the project's copy or the whole project goes away. Claude Enterprise organizations meet this behavior in the Compliance API with Delete file, applied to the project's copy, and with Delete project.